For single-batch data, the scvi-tools skill in Anthropic's Bio-Research plugin selects highly variable genes (HVGs) on a copy of the AnnData object. Its data preparation reference normalizes and log-transforms that copy for HVG selection only, uses the `"seurat"` flavor (or `"cell_ranger"`), and transfers the `highly_variable` annotation back to the original object.

```python
adata_hvg = adata.copy()
sc.pp.normalize_total(adata_hvg, target_sum=1e4)
sc.pp.log1p(adata_hvg)

sc.pp.highly_variable_genes(
    adata_hvg,
    n_top_genes=2000,
    flavor="seurat"  # or "cell_ranger"
)

adata.var['highly_variable'] = adata_hvg.var['highly_variable']
```